**What `claude_file_uploaded` tells you about an upload**

*Q: I remember upload events in the Claude Compliance API including the file's name. My script still reads `filename`, but gets nothing. What changed, and can I tell if the file went into a project?*

The `filename` field on `claude_file_uploaded` is deprecated and no longer populated. The activity feed at `GET /v1/compliance/activities` carries the object ID instead, and you resolve the name through the Compliance API. That ID is `claude_file_id`, a required field with values like "claude_file_01HX...".

For projects, read `claude_project_id`. It holds the project ID if the file was uploaded to a project, and it is optional and nullable. Update the script to key on `claude_file_id` and resolve names separately.